Together, `mail.from` and `mail.recipients` define the two ends of an alert email from a self-hosted Claude Managed Agents server. `mail.from` holds the address that the emails come from. `mail.recipients` holds the addresses they go to, and every address in that list gets every alert, with each recipient able to see the others. Both settings are required for email, neither has a default, and neither accepts a display name.